# Worked example: one prompt under inference hooks

This example follows a single prompt at a hypothetical Claude Enterprise organization that uses inference hooks, the inline data loss prevention (DLP) feature Anthropic released in beta on August 5, 2026.

**Setup.** The organization's security vendor has built an integration, which is possible because inference hooks runs on a webhook-based protocol with a documented schema. The organization points itself at that vendor's platform, which now acts as its security server.

**The prompt.** An employee types a request in chat. Generation does not begin yet. Claude first sends the prompt and its surrounding context to the security server and waits, since it proceeds only once it holds a verdict.

**The verdict.** The server answers either allow or deny. An allow lets the request go ahead, while a deny keeps the content from reaching the model.

**How settings shape the rollout.** If the organization runs shadow mode, the outcome is always allow. Role-based exclusions and percentage-based rollouts are two further ways to simplify rollout. The organization can also adjust failure-policy tolerance, timeouts and other settings to suit its risk tolerance.

A real customer described this step in Anthropic's announcement. Andrew Grimmett, Bandwidth's Vice President of Information Security, said: "Inference hooks add a checkpoint to inspect what's flowing to Claude in real time, before the model ever sees it." He continued, "This lets us safely move faster on AI without giving up control."